Amara believes she has written every callback her Zoom listener class needs, yet her Windows build still insists that the class can't be created. She suspects one of her methods differs slightly from what the library expects.

For code that implements Zoom Meeting SDK event interfaces on Windows, such as `IAuthServiceEvent` and `IMeetingServiceEvent`, the Zoom plugin's troubleshooting checklist gives two recommendations. The plugin lives in Anthropic's knowledge-work-plugins repository. One recommendation is to mark each implemented method with the C++ `override` keyword, which catches signature mismatches. The other is to verify that each method signature matches the SDK headers exactly. Both appear under the error `C2259: cannot instantiate abstract class`. Amara adds `override` to each callback, then compares her declarations against the SDK headers line by line until the mismatched one turns up.